Null is a legitimate value for the organization, conversation, and model identifiers that reach your verdict server, so type all three as optional strings. When filled in, they look like this:

```json
{
  "tenant_id": "11111111-1111-1111-1111-111111111111",
  "session_id": "22222222-2222-2222-2222-222222222222",
  "model": "claude-sonnet-4-5"
}
```

The first two are opaque. Never parse the conversation value, and remember that Claude Code supplies it from the client on a best-effort basis. These fields, `tenant_id`, `session_id`, and `model`, belong to the prompt frame of Inference hooks (Claude Enterprise only).